cubic is an AI-powered code review platform that uses Claude to help engineering teams ship high-quality code faster. Former Instagram and Meta engineers founded the company. Its two founders are Allis Yao, who previously led engineering teams at Instagram and Meta, and Paul Sanglé-Ferrière. Anthropic published a customer case study about cubic under the Claude Platform label.